A researcher building a tool that checks mathematical proofs is wiring up Claude Mythos Preview through the Claude API. She hasn't configured any reasoning settings, and she wants to know what the model does by default and how to request reasoning with a token budget.

On Claude Mythos Preview, a request with no `thinking` parameter runs in adaptive mode. Extended thinking is the option that takes a budget. She requests it by setting `thinking.type` to `"enabled"` and adding `budget_tokens` to the `thinking` object.

Both facts appear in the 400 error that the model returns for `"disabled"`, a type it rejects because it always thinks: `Thinking defaults to adaptive mode when not specified; use "thinking.type.enabled" with "budget_tokens" for extended thinking.` For simple proofs that call for less thinking, she can omit `thinking` and lower effort.